**Security cookies that Anthropic sets on claude.ai**

Four first-party cookies with a security purpose appear on claude.ai, and because Anthropic classes them as necessary, users cannot decline them. The 13-month cookie, also present on anthropic.com, is `__ssid`. The 10-month cookie, shared with console.anthropic.com, is `anthropic-device-id`. Two last 1 year: the one limited to claude.ai is `cai_touch`, and the one that also applies to anthropic.com and claude.dev is `anthropic-consent-preferences`.